Skills and CLAUDE.md are the two ways to make a Claude Code prompt repeatable once it works for your project. Saving the prompt as a skill lets anyone on your team run it as a `/command`. Recording the conventions Claude learned in the CLAUDE.md file gives every session that context from the start. To collect material for the second step, you can ask Claude Code:

```text
summarize what we did this session and suggest what to add to CLAUDE.md
```